**Q: Claude Code asks me to trust my home folder every single launch. Which setting makes it remember?**

No setting does. When you start Claude Code directly in your home directory, your acceptance of the workspace trust dialog is held for the current session only. It isn't written to disk, so the prompt comes back on each launch. The fix is to change where you start: launch Claude Code from a project subdirectory instead. There, trust acceptance is saved per directory, so your answer carries over to later sessions in that folder. The workspace trust dialog is the prompt that interactive sessions show when started in a folder you haven't trusted.